Marketing, sales, SEO (search engine optimization), AI search, content, ads and launches are the seven areas of go-to-market (GTM) work named in the tagline of one Claude marketplace connector. That tagline reads "Your AI growth agent for GTM: marketing, sales, SEO, AI search, content, ads and launches." The connector it describes is Revnu, whose marketplace page is claude.com/marketplace/plugins/revnu.